**Q: Two quick ones on SEP-2484. Did it change the MCP SDK tier thresholds, and do I need a traceability file to contribute a test for behavior already in the spec?**

No to both. SEP-2484, the Model Context Protocol proposal created 2026-03-27, strengthens the foundation of SEP-1730 (SDK Tiering) but leaves its tier definitions and thresholds alone; Tier 1 requires a 100% conformance pass rate and Tier 2 requires 80%. As for your contribution, conformance scenarios that cover existing spec behavior and aren't tied to a new SEP remain welcome. They are not required to carry a traceability file, the `sep-NNNN.yaml` file that maps a SEP's normative requirements to checks or exclusions.